`client.files.list()` and `client.files.delete()` cost nothing to call, and neither does `client.files.upload()`. These are file operations of the Claude Files API, shown here by their names in the TypeScript SDK (0.119.0 or later, no beta header). Charges arise elsewhere: when a Messages API request references a file by `file_id` in a content block, the file's content is billed as input tokens. The Files API is not available on Amazon Bedrock or Google Vertex AI.